**Questions and answers about Etherscan in the Claude marketplace**

*What is Etherscan, and what is listed for Claude?*
Etherscan is a block explorer, a service for looking up blockchain records, and its marketplace listing calls it the most-used one in crypto. The listed item is a connector that supplies Claude with tools for exploring wallets, tokens, transactions, contracts, logs, blocks and gas. It covers 60+ EVM chains, which are blockchains compatible with the Ethereum Virtual Machine.

*Must a user sign up with Etherscan or obtain credentials first?*
The listing says no: "No API key or account is required."

*How many tools does the connector have?*
Seventeen are listed. Fifteen share the prefix `get_`, such as `get_logs`, `get_transactions` and `get_gas_oracle`. The other two are `render_etherscan_widget` and `resolve_ens_name`.

*Can results be shown visually?*
Yes. The connector offers an interactive dashboard that renders results as a visual card, which the listing describes as clean.

*Which results can the dashboard display?*
It renders four kinds: wallet, transaction, token and contract results.

*Is the dashboard required in order to use the connector?*
It is not. The listing marks the dashboard as optional.